New tokens and a new certificate authority (CA) are required for the tunnel that replaces a compromised MCP tunnel in Claude Enterprise. The requirement holds whether you follow the Helm setup or the Docker Compose setup. The response also has you delete the old install's stored credentials before setup, so that a new install doesn't use the old CA again. On Helm those credentials are in Kubernetes Secrets, and on Docker Compose they are in the `data/` directory.